**Getting into a previewed page, and back out, without a mouse**

Hugo is resting a wrist injury and runs Claude Desktop by keyboard alone. Cowork has built him an event sign-up page, and he wants to try it in the panel where it is displayed.

Claude Desktop v1.19367.0 (2026-07-07) added keyboard access to the Cowork preview pane, the panel that shows a loaded page. It takes three steps:

1. Press Tab until focus reaches the "Preview page" control.
2. Press Enter to move focus into the loaded page.
3. Press `F6`, or `Ctrl+F6`, to move focus back out.

Hugo tabs to "Preview page", presses Enter, and is inside the sign-up page. When he has feedback for Claude, he presses `F6` to leave the page and return to the rest of the app.